**Giving slow-starting on-demand runners time to register**

When a workload needs longer than the server-side lease to start, its Claude Code on-demand runner can't register, because its single-use work order has expired along with that lease. To size the lease, measure the p99 time between the orchestrator receiving a spawn request and the runner registering, including queueing for capacity on your platform and not just booting. Use that figure or a higher one for `--expected-spawn-seconds`, identical across all orchestrator replicas. This applies to self-hosted environments, which Team and Enterprise plans have in public beta.